**Q: I assumed Anthropic's Go SDK went stable well before the Ruby one, since Go existed first. Did it?**

No, Ruby beat it by one day. The official SDK milestones in spring 2025 ran like this:

- March 31, 2025: the Java SDK moved from beta to its first stable release, and the Go SDK moved from alpha to beta.
- April 9, 2025: the Ruby SDK launched in beta.
- May 21, 2025: the Ruby SDK reached its first stable release.
- May 22, 2025: the Go SDK reached its first stable release.

Go entered beta before Ruby launched, yet the stable order was Java, then Ruby, then Go.